**What do I need to install to use dynamic workflows from the Python Agent SDK? Do I have to set up the Claude Code CLI separately?**

No separate CLI install is needed. Dynamic workflows require Claude Code CLI v2.1.154 or later, and `claude-agent-sdk` 0.2.90 and up bundle a CLI that meets this requirement. Installing with that version floor is enough:

```
pip install -U "claude-agent-sdk>=0.2.90"
```

One trap catches notebook users. If your kernel had already imported an older version of the SDK before you upgraded, restart the kernel so that Python picks up the new one. You can confirm which version is loaded like this:

```python
import claude_agent_sdk
print(f"claude-agent-sdk {claude_agent_sdk.__version__}")
```